**`~~project tracker` in the productivity plugin**

`~~project tracker` is the placeholder for the project tracker category in the productivity plugin of anthropics/knowledge-work-plugins, and it refers to whichever tracker the user connects. The plugin includes five servers here: Asana, Linear, Atlassian (Jira/Confluence), monday.com and ClickUp. Beyond those, its CONNECTORS.md lists Shortcut, Basecamp and Wrike as other options for the category.